When a dependency is small, lacks active maintenance and gets a poor result from the automated dependency scorer OpenSSF Scorecard, keeping it may be the riskier choice. Anthropic's view is that it is often safer to have a frontier model reimplement just the functionality the project really uses. The company wants teams to regard this as "a standard response to an unhealthy dependency, not an exotic workaround." Its "Zero Trust for AI Agents" guide names the practice AI vendoring.